A self-hosted Claude Managed Agents (beta) worker needs time after SIGTERM: it has to end any running tool call and upload changed memory store files before a hard kill arrives. Allow 60 seconds, or 210 seconds for a Python worker. Docker's default falls short, since it follows the stop signal with SIGKILL after only 10 seconds. Extend the wait by adding `--stop-timeout 60` to `docker run` (`--stop-timeout 210` for Python), or enter the matching value as your orchestrator's termination grace period.